Claude's cloud browser runs on Anthropic's servers and is in beta, rolling out gradually on Pro, Max, and Ultra plans. A user who signs in to a site there and doesn't want Claude to stay signed in as them should sign out before handing the browser back. The sign-out covers two places: the site itself, and any account used to sign in to it, such as Google or Apple.